**The `poll_status` object**

`poll_status` is a nested object in the example response of the Claude API's Get Federation Issuer endpoint, which retrieves a registered external OIDC identity provider by its `fdis_...` ID. It contains three fields: `consecutive_failures`, shown as the number `0`, and the timestamps `last_fetched_at` and `next_poll_at`.

```json
"poll_status": {
  "consecutive_failures": 0,
  "last_fetched_at": "2019-12-27T18:11:19.117Z",
  "next_poll_at": "2019-12-27T18:11:19.117Z"
}
```